**The `content` array of a tool-result message starts with `tool_result`**

`content`, in a Claude API user message that returns tool output, has a fixed order: every `tool_result` block first, then any `text`. This message is rejected with a 400 error because the text leads:

```json
{
  "role": "user",
  "content": [
    { "type": "text", "text": "Here are the results:" },
    { "type": "tool_result", "tool_use_id": "toolu_01" }
  ]
}
```

Moving text behind the results is valid as long as the preceding assistant turn called only client tools, meaning tools that your own code runs.